Local and remote participants share one interface in the Zoom Video SDK for Windows. Either kind of `IZoomVideoSDKUser` answers `getUserID()`, `getUserName()`, `isHost()`, `isManager()`, `getVideoStatus()` and `getAudioStatus()`, and offers `getShareActionList()` and `getRemoteCameraControlHelper()`. You get yourself from `getMyself()` and the others, as a vector, from `getRemoteUsers()`:

```cpp
session->getRemoteUsers()
```

The Zoom plugin's guide in knowledge-work-plugins places both calls, along with `getSessionName()`, `getSessionID()` and `getSessionHost()`, on the object that `getSessionInfo()` returns: `IZoomVideoSDKSession`.